**Q: No pin, zero quota on the default model in Bedrock. Claude Code falls back on its own, right?**

Don't count on it. When nothing is pinned and your Amazon Bedrock account has no quota for Claude Code's default model, requests can fail, and they can keep failing until you act. That is a different case from the default model being unavailable, where Claude Code shows a notice and uses an earlier version for the session.

You have two fixes: raise the quota for the default model, or pin a model version by setting an `ANTHROPIC_DEFAULT_*_MODEL` variable to a specific Bedrock model ID, for example:

```bash
export ANTHROPIC_DEFAULT_OPUS_MODEL='us.anthropic.claude-opus-4-8'
```